"Reused prompt text costs a tenth of normal, right?" asks a developer pricing a museum audio-guide chatbot that repeats the same exhibit catalog in every conversation. He is comparing several Claude models.

A tenth is only the standard rate. With prompt caching, a cache read (reusing stored prompt content) is billed as a share of the model's base input price, and the share differs by model:

- 2.5% on Claude Fable 5.2, Mythos 5.2, Fable 5.1 and Mythos 5.1
- 5% on Claude Opus 5.6, Opus 5.5, Sonnet 5.6 and Sonnet 5.5
- 10% as the standard rate

Applied to base prices per million input tokens, Claude Fable 5.2 reads cost $0.20 (2.5% of $8), Claude Opus 5.6 reads also cost $0.20 (5% of $4), and Claude Sonnet 5.6 reads cost $0.10 (5% of $2). His comparison needs a separate rate for each model.